**Q: For a Zoom Video SDK project on Windows that uses jsoncpp, I believe the linker needs entries for jsoncpp as well as for the SDK itself. Correct?**

Correct for the configuration in the Zoom plugin's Build Errors Guide, part of Anthropic's knowledge-work-plugins repository. Its Visual Studio linker setup for the Zoom Video SDK for Windows covers both libraries in two settings. Linker → General → Additional Library Directories gets the SDK's library folder and the jsoncpp library folder under `C:\vcpkg`:

```
$(SolutionDir)SDK\lib
C:\vcpkg\packages\jsoncpp_x64-windows\lib
```

Linker → Input → Additional Dependencies gets the two library files:

```
sdk.lib
jsoncpp.lib
```

The first setting lists directories, while the second lists the `.lib` files by name.